Reading stored data and deleting expired data continue after the last new object lands in your bucket, so an end to writes is not a signal to cut access. The signal is a confirmation from the Anthropic account team that Anthropic no longer uses the bucket. Until it comes, an organization leaving customer-owned storage on Google Cloud in the Enterprise Frontier Safeguards (EFS) beta leaves Anthropic's grants in place.